**Can my own uploaded Skill be referenced by a catalog version in a Messages call, the way Anthropic's can?**

The catalog version is accepted only for Anthropic Skills, the pre-built ones with `"type": "anthropic"`. For a custom Skill in the `container` parameter of a Claude Messages API request, `version` takes either a version ID or `latest`. Anthropic Skills accept those two forms plus the catalog version.

```python
container = {
    "skills": [
        {
            "type": "custom",
            "skill_id": "skill_01AbCdEfGhIjKlMnOpQrStUv",
            "version": "skver_01AbCdEfGhIjKlMnOpQrStUv",
        },
        {"type": "anthropic", "skill_id": "xlsx", "version": "latest"},
    ]
}
```

This Python value pins the custom Skill to one version ID, which suits production, and lets the `xlsx` Skill follow its newest version.